**Reading response headers from streams and errors in Ruby**

Access to response headers, on streams as well as on errors, opened up in the Anthropic Ruby SDK with release 1.10.0 on 2025-09-29. To read a message stream's status or headers through methods on `MessageStream`, a project needs release 1.13.0 (2025-10-29), which added `status` and `headers`. That release also made the core HTTP client handle thread interrupts.